**I'm putting together a little "badges earned" page from Claude Academy enrollments in the Admin API. Where do I find the course name and the date the badge was awarded? Are they always filled in?**

Both are on the enrollment object, and either can be `null`.

The name is in `course_title`, which gives the course's title in English. It is `null` if the course isn't offered to your organization, so plan a fallback label such as the `course_id`.

The date is in `badge_issued_at`, the time in UTC when the member got the course's badge. A `null` there means that the member doesn't have the badge, so your page can list only the enrollments where that field holds a time.